The Account Intelligence breakout of Anthropic's agent-sdk-workshop sets its scenario around four mock accounts with upcoming renewals, each a different archetype. A-2201, Pelledryn Data Sciences, looks great on paper and renews in 30 days, but its interaction notes hold something worth finding. A-3340, Azurite Clinical Networks, shows obvious at-risk signals: declining usage and three support tickets in the last month. A-1908, Glasswick Content Works, is a rock-solid, multi-year customer where the question is what to expand. A-4477, Wireflint Data Systems, is new-ish, quiet, on a small contract and hard to read.